**Must I look anything up before my first chat list call?**

*I assumed every Compliance API request begins by resolving a user ID.*

That assumption holds for just one case. Listing chats across your whole Claude Enterprise organization has no prerequisite lookup: with a Compliance Access Key that holds `read:compliance_user_data`, you can call List chats right away and leave the user filter off. User IDs come into play only when you want the chat list narrowed to specific people. For that, get the IDs from List organization users and pass them as `user_ids[]`. The remaining chat, file and project endpoints don't go through users at all, because each takes a resource ID directly, such as a chat's `claude_chat_...` ID.